**Do Inference hooks see a tool call before it executes, or is it only an after-the-fact log?**

Before. When **Validate tool calls** is on, the tool calls in each of Claude's responses go to your AI security server, and they wait for its verdict before they run. It's a gate rather than an audit trail.

A new Inference hooks configuration has the switch on by default, but don't take that as a sign that tool calls are already covered. It has no effect while **Enforce verdicts** is off, and it works only while **Check prompts and tool calls** is on. Inference hooks are available only to Claude Enterprise organizations.